Linking Claude to enterprise data sources, FactSet and MSCI among them, involves admins, who can authorize the connections and then bundle them into plugins that their teams use. Anthropic described this path when it announced its Cowork updates for finance. The place to do it is the connector directory, found in Claude's settings.